The cleared value of `programs.efs`, a field on a customer's user profile on Claude Platform, depends on the SDK language. After a platform removes the Enterprise Frontier Safeguards (EFS) eligibility mark, the field usually becomes:

- `None` in Python and Rust
- `nil` in Ruby
- `Optional.empty()` in Java
- `null` otherwise

C# and Go name the field `Programs.Efs`. Clearing usually takes seconds. A value remaining after 10 minutes means some features might still be in effect, and the platform should contact its Anthropic account team.